**How do I limit which sites Claude's browser use tool can visit? Is checking the URL Claude asks for enough?**

Checking only the requested URL falls short. For the `browser_toolset_20260801` toolset, restrict reachable hosts to a domain allowlist, meaning a list of the only domains the browser may contact, and enforce it at the network layer. Then check the allowlist again in your `navigate` handler, the code that runs Claude's page-loading calls, after redirects. That second check covers the case where an allowed URL redirects to a different host.

Also block loopback, link-local, and private address ranges unless the task needs them. These controls are yours to build: the browser runs in your environment, and the Claude API doesn't filter the URLs Claude opens.